# Troubleshooting Weak AI Drafts of Classroom Materials

These entries apply guidance from Claude Academy's "AI Fluency for K-12 Educators" course. The course teaches the Description-Discernment loop, in which a teacher describes what they want from an AI tool, judges the response and describes again.

**The draft reads as if it were written for any classroom.**
Check how much context the prompt supplied. Effective Description is specific, and the course's rule is that the more teachers share about themselves, their students' needs and their teaching habits, the better. Add that information and ask again.

**The draft does not sound like you, or it is less demanding than your usual work.**
Upload past materials. Unit plans, rubrics and strong examples help AI match a teacher's voice and rigor.

**The first response missed the mark.**
This is an expected stage, because an opening prompt rarely produces the right result. The loop is iterative: work out what the response teaches you about your request and use that to refine the next prompt.

**Your revision request was "make it better".**
The course steers teachers away from that wording and toward concrete revision prompts that name the change. Its example is "shorten the steps in the center directions and add a picture cue for each one". That prompt identifies the part of the material to alter and states two specific edits.

**You cannot tell whether the revision helped.**
After submitting a concrete revision prompt, compare the revised version to the original and look for the changes you requested.